# Runbook: rolling out the 1-hour prompt cache to live conversations

This runbook covers a Messages API service that caches conversations for 5 minutes and is moving to the 1-hour duration because its users pause between turns. Trial counts come from Anthropic's October 21, 2026 tests on Claude Fable 5.1, Claude Opus 5.5, Claude Sonnet 5.5 and Claude Haiku 5.5, which used no tools.

1. **Record the expected gain.** Besides any cost effect, the longer duration helps response time. On Claude Sonnet 5 and Claude Opus 5, a turn that followed a pause kept its warm-cache latency, meaning the latency of a request that reads the cache, under the 1-hour setting.

2. **Start new conversations at 1 hour.** They avoid the mid-conversation change altogether.

3. **Budget one rewrite for each live conversation you switch.** The first 1-hour request with a new turn writes the whole prompt at the 1-hour price. Reads resume straight afterwards: in 36 of 36 trials the following 1-hour request read all of it.

4. **Check how the system prompt was cached.** If it has been on the 1-hour duration since the conversation's first request, it survives the switch. It was read in all 12 such trials.

5. **Skip the resend trick.** Sending the same prompt again, unchanged but marked 1 hour, looks like a cheap upgrade because it reads the existing 5-minute entries (31 of 31). It does not lengthen their life. Eight minutes later the identical request found nothing to read (12 of 12).

6. **Verify.** In each response's `usage` fields, expect one large write on the switching turn and reads on the turns after it.